**Long responses from the Claude API take too long to finish. Fast mode is the only fix for that, right?**

No. Fast mode is one latency lever, and it is a paid one. A task's time is approximately calls × time to first token, plus output tokens ÷ output speed, plus everything outside the model. Fast mode works on the middle term, and so does producing fewer output tokens, which adds no cost. Thinking counts among those tokens whether or not it is displayed. Consider both options together, with the cost of fast mode beside its gain.

"Adds no cost" refers only to dollars. Shorter output can change the answers, so check quality with your eval and time the change on your own workload before calling it a win.